The author of a regex explainer on the Claude API worries that a random sample of eval cases will bury the few failures among easy successes. He would rather hand the tuning loop only the gnarliest patterns, those that scored worst.

In a hillclimb, the analyzer is the step that studies results on the train split and proposes fixes. A randomly drawn train split does not stop it from concentrating on what went wrong, because it can still focus on the failures within train. A slice hand-picked from the worst cases shows it only pathological examples, so its fixes target the tail rather than the population of patterns users submit. Such a slice also improves on re-run by chance, through regression to the mean.

He therefore draws the split at random, stratified by `tags[0]`, and directs the analyzer's attention to the failing cases inside train.